**Ruby one-liners for Message Batches, annotated**

Message Batches in the Claude API process a group of message requests as one job. Several routine tasks fit on a single line in the Claude Ruby SDK. Below, `batch` is the object returned when the batch was created.

**Block until the batch is finished**

```ruby
sleep 60 until client.messages.batches.retrieve(batch.id).processing_status == :ended
```

The `until` modifier re-evaluates the condition after each 60-second sleep, so every pass retrieves the batch again. The right-hand side is the Symbol `:ended`, because the string `"ended"` would never match.

**Turn a succeeded result into a string**

```ruby
text = result.message.content.filter_map { |block| block.text if block.type == :text }.join
```

`result` is `entry.result` for an entry from `results_streaming` whose type is `:succeeded`. The expression picks out the text blocks of the message content and concatenates them. Refused and cut-off replies also count as succeeded, so pair this line with a check of `result.message.stop_reason`.

**Go through your batches**

```ruby
client.messages.batches.list.auto_paging_each
```

Listing is done by chaining `auto_paging_each` onto `list`.

**Use a beta feature**

```ruby
client.beta.messages.batches.create(betas: betas, requests: requests)
```

Beta features need the beta namespace, `client.beta.messages.batches`, in place of `client.messages.batches`. The `betas:` argument goes next to `requests:`. In this line, `betas` and `requests` are variables that your code has already built.